During code review, a contractor maintaining a retailer's internal tools notices that the reply to a chat deletion seems to hold the same identifier under two names. A teammate's code reads one of them, and he wonders which is correct.

Both names appear in the `ChatDeleteResponse` object, which Anthropic's Compliance API uses as the response for deleting a Claude chat with `DELETE /v1/compliance/apps/chats/{claude_chat_id}`. The string field `claude_chat_id` gives the ID of the deleted chat. The string field `id` is deprecated, and it always has the same value as `claude_chat_id`.

Code that reads `id` should be switched to read `claude_chat_id`. Since the two values never differ, the change doesn't alter what the program receives; it only removes the dependence on a deprecated field.